**Q: Writing a response parser for the Claude API. Is there only one kind of block related to thinking?**

Plan for more than one. A response from the Claude API may include thinking blocks, and it may also include redacted thinking blocks. A parser that recognizes only the ordinary thinking block has a gap, since the redacted variety can show up in a response as well. Give each of the two its own handling in your code so that neither one falls through as unknown content. The Thinking blocks reference page on Claude Platform describes both kinds side by side, and it is the place to get their details before you finalize the parser.